**Which tools does BillingMart give Claude for building invoices? I'm especially curious about going from a quote to an invoice.**

The tool list for BillingMart's MCP server in the Claude marketplace includes `convert_estimate_to_invoice`, whose name matches the quote-to-invoice step you describe. Other listed tools in this area include `create_draft_invoice`, `create_deposit_invoice`, `add_line_item` and `add_to_invoice`. You reach them by asking Claude in natural language once it is connected to your BillingMart workspace. Keep in mind the listing's general rule for this server: writes create drafts, and anything that sends a communication or moves money becomes a request for human approval in BillingMart.